The Asana developer console, at `https://app.asana.com/0/my-apps`, is where manual setup of the Asana plugin for Claude Code begins. A user creates a new app there and then, under **OAuth**, adds this exact Redirect URL:

```
http://localhost:8080/callback
```

The last part of the step is copying the app's Client ID and Client Secret, which are needed when the Asana V2 MCP server is added to Claude Code.